Mapping dependencies, building the manifest, running the work queue and rerunning the build are the mechanical jobs of a language migration, and the Claude Code Migration Kit handles them with tools in `scripts/`. Dependency mappers cover Python, JS/TS and C headers. The other tools are `scripts/make_manifest.py` (manifest builder), `scripts/queue_runner.mjs` (queue runner) and `scripts/build_daemon.sh` (build daemon). Each script has test trees and expected outputs, which the kit keeps in `fixtures/`.